**Q: We'd like Claude to stay out of one Slack channel. My plan is to disable it and then delete the channel from Claude Tag, which should block Claude there for good. Sound right?**

No, removal is not a way to keep Claude out. In Anthropic's beta Organization API, Remove Slack Channel deletes the channel's stored settings:

```
DELETE /v1/organizations/claude_tag/slack_channels/{id}
```

Those deleted settings include the channel's own `enabled: false`. Once it is gone, the channel inherits its settings again, and the next time Claude is used in it, Claude can set the channel up anew under a new identifier. The requirement to disable a channel before removing it only guards against removing a channel in use by mistake.